`response` and `source_information` are the two Python variables that the Claude Cookbook tutorial "How to build a RAG system using Claude and MongoDB" (March 6, 2024) prints at the end of its run. They come from `handle_user_query`, the tutorial's function that searches a MongoDB collection and then calls `claude-opus-5-5`. The first `print` shows Claude's answer after a "Response:" label. The second shows the retrieved articles after a "Source Information:" label.

```python
response, source_information = handle_user_query(query, collection)
print(f"Response: {response}")
print(f"\\nSource Information: \\n{source_information}")
```